The cost report of the Claude Enterprise Analytics API can be grouped by RBAC group, meaning the role-based access control groups an organization has set up for its members. Grouped this way, the report gives per-department spend for chargeback, the practice of billing costs back to the teams that incurred them. No export of per-user rows is needed to arrive at those department figures.